**Specification: a lint step for advised agent definitions**

Our build pipeline inspects each Claude Managed Agents (beta) definition before calling `client.beta.agents.create(...)` in the Python SDK. These rules concern the advisor, the model that a session's primary thread may consult in the middle of a turn.

**Rule 1: two keys.** An enabled advisor is `{"type": "enabled", "model": "<model id>"}`. Flag any third key, since `type` and `model` are the only fields the member has.

**Rule 2: one location.** The advisor belongs in the `advisor` member of `multiagent`. Flag any attempt to declare it under `subagents.predefined_agents` or `workflows.predefined_agents`. Do not flag an advisor for lacking a roster of subagents, because it works with one or without one.

**Rule 3: the reserved name.** While an advisor is enabled, `anthropic.advisor` is taken. The API answers with a 400 when an agent with that literal name is listed.

**Rule 4: Claude Fable 5.2 and Claude Mythos 5.2.** An agent on either model accepts `claude-fable-5-2` or `claude-mythos-5-2` as its advisor and nothing else.

```python
FABLE_MYTHOS = {"claude-fable-5-2", "claude-mythos-5-2"}

def lint_advisor(agent_model, advisor):
    problems = []
    if advisor.get("type") != "enabled":
        return problems
    if set(advisor) != {"type", "model"}:
        problems.append("advisor takes exactly type and model")
    if agent_model in FABLE_MYTHOS and advisor.get("model") not in FABLE_MYTHOS:
        problems.append("advisor must be claude-fable-5-2 or claude-mythos-5-2")
    return problems
```

The function covers rules 1 and 4.

**Left to the server.** The linter does not rank every model. The platform validates pairing when the agent is saved: the advisor must clear a minimum capability bar, and the agent's model must not be more capable than the advisor, although equals may pair. A violation is a 400. The valid pairs mirror the executor-advisor table of the Messages API advisor tool, so the pipeline reports the 400 to the author unchanged.